**Registry hives and Windows stores in the srt exclusion list**

The profile read grant of Anthropic Sandbox Runtime (srt) on Windows (alpha) denies the sandbox group the registry hives `NTUSER.DAT*`, `ntuser.ini`, `ntuser.pol` and `%LOCALAPPDATA%\Microsoft\Windows\UsrClass.dat*`. Windows' own stores are protected too: `Credentials`, `Protect`, `Vault`, `Crypto` and `SystemCertificates` under both `%APPDATA%\Microsoft` and `%LOCALAPPDATA%\Microsoft`, plus `IdentityCache`, `TokenBroker`, `OneAuth`, `Windows\INetCookies`, `Windows\INetCache` and `Windows\WebCache` under `%LOCALAPPDATA%\Microsoft`. The browser caches are protected, not merely ungranted, because they hold cookie and history databases and pages fetched with the user's sign-ins.